**startAudio() in the Zoom Video SDK Windows samples**

`sdk->getAudioHelper()->startAudio();` is the call that connects audio in the Zoom Video SDK Windows samples. The Zoom plugin's samples reference places it inside the `onSessionJoin()` override rather than in the join step, under the rule "Connect audio in callback, not during join". To match, the join configuration sets `context.audioOption.connect` to `false`:

```cpp
context.audioOption.connect = false;  // Join config

void onSessionJoin() override {
    sdk->getAudioHelper()->startAudio();  // Connect here
}
```